**Q: I'm about to write my first Agent Skill for Claude. My plan is to write thorough documentation covering every case I can think of, then test it at the end. Sound right?**

Reverse the order. When you author an Agent Skill (instructions in a `SKILL.md` file that Claude reads when they become relevant), create your evaluations before you write extensive documentation. An evaluation is a test scenario that checks whether Claude handles a task the way you expect.

Writing the documentation first tends to produce pages about problems you imagined and requirements that might never materialize. Evaluations built first tie the work to real failures, so the Skill ends up solving problems that actually occur.